The bash tool for Claude delivers command output in a single handoff, with no streaming. After Claude emits a `tool_use` block naming a command, the application runs it in its shell session. Claude sees none of the printed text until the application sends its next request containing the `tool_result` block, such as:

```json
{
  "type": "tool_result",
  "tool_use_id": "toolu_01A09q90qw90lq917835lq9",
  "content": "bash: /root/sensitive-file: Permission denied",
  "is_error": true
}
```